**Q: Breaking "add Claude login" into tickets. What are the stages, in order?**

Signing in with Claude, which is in beta, takes six steps. The first three produce an OAuth app in the Claude Console, and the last three put that app to use:

1. Choose a client type, confidential or public.
2. Create the app in the Claude Console.
3. Set up client authentication. A public client skips this step.
4. Write the sign-in code that uses the app.
5. Test sign-in.
6. Publish the app.

Schedule the Console work first, since the sign-in code depends on the OAuth app. Endpoints, parameters, and behavior can change during the beta.